Code ported from the Claude Messages API to Managed Agents may place retrieved documents directly in a user message and expect citations in the reply. Neither assumption carries over. Managed Agents takes such documents only through tool results, and its `agent.message` events come without citations. Every document block returned from a tool should still set `citations.enabled` to `true`. These rules describe how Managed Agents treats the `search_result` block, the format for developer content labeled with a source and title.